Hannah has just added the Small Business plugin to Claude for her yoga studio. She dreads explaining what the studio does, and how it operates, every time she asks for help with a different chore.

The plugin's setup skill, `smb-onboard`, handles this. A skill is a set of instructions Claude follows for a specific task, and this one has three parts. It asks Hannah about her business, it helps her connect her tools, and it saves her context so that every other skill in the plugin knows it. `smb-onboard` works with all connectors, the links through which skills read from her tools. To run it, Hannah types `/` in the chat bar and picks it, or describes the setup job in plain English.